**`incomplete: true` and tool-call refusals under server-side fallback**

`incomplete: true` on a closing block tells a streaming Claude API client to leave that block out. This applies when the request combines server-side fallback with Resumable Messages (beta header `resumption-2026-10-08`). The `fallback` block then takes the `index` of the omitted block. With the same combination of features, a refusal that occurs inside a tool call can also fall back.